Two reviewers disagree about a desktop utility that opens files. Hana thinks the person typing the command is the untrusted party, while Owen thinks the danger lies in whoever wrote the file. A worked answer appears in "The vulnerability detection agent", a Claude Cookbook recipe from April 22, 2026 that uses the Python Claude Agent SDK and `claude-opus-4-7`. A trust boundary is the point where untrusted input crosses into the program. For the demo CLI `canary`, the agent's refined sample threat model placed it between the untrusted file content and the parser, not between the caller and the process, because caller and process have the same uid. That placement holds for `canary` as described there: a local tool, not network-facing, running as the invoking user on a file the attacker fully controls.